An export job written by data engineer Cheng Mukherjee is supposed to load every change in an agent's memory store into a warehouse table, yet the table holds only the most recent few changes. The job makes one request and stops.

List Memory Versions, a beta endpoint of the Claude API, is paginated. A response has `data`, one page of `memory_version` objects, and `next_page`. Versions are ordered by `created_at` descending, so the newest come first, with `id` breaking ties. Cheng omits `page` on the first request, then passes each `next_page` value back as `page`:

```bash
curl "https://api.anthropic.com/v1/memory_stores/$MEMORY_STORE_ID/memory_versions?page=$NEXT_PAGE" \
    -H 'anthropic-version: 2026-10-21' \
    -H 'anthropic-beta: agent-memory-2026-07-22' \
    -H "Authorization: Bearer $ANTHROPIC_API_KEY"
```

The loop ends when `next_page` is `null`, which means that no results remain.